**`interrupt()` and unread messages (Agent SDK)**

`interrupt()` stops the response that Claude is producing in a Claude Agent SDK streaming-input session, but it doesn't discard user messages that are waiting. Messages you sent before the interrupt that Claude hadn't read yet still reach Claude once the interrupted response ends. Streaming input is the mode in which one session stays open for several messages. The behavior is the same whether you call `interrupt()` on the TypeScript `Query` object or on the Python `ClaudeSDKClient`.